Marisol runs IT for a furniture wholesaler whose sales staff copy email threads and spreadsheet rows into Claude Desktop by hand. She wants Claude to read that material directly, and she wants to know where it travels when it does.

The remote Microsoft 365 connector for Claude Desktop on 3P (the third-party setup, where conversations go to the organization's inference provider) fits her goal. It gives Claude access to the organization's Outlook, OneDrive, SharePoint, and Teams data.

Anthropic hosts this connector, so data in transit passes through Anthropic's infrastructure, which is based in the United States. Anthropic does not collect or store any data that transits through the server. Whatever Claude reads through the connector becomes part of the conversation, and that conversation goes to the wholesaler's inference provider. Marisol therefore also looks at how that provider handles data.